**How to handle a refusal in a streamed Claude Messages API response**

When a response is streamed, output can reach the application before a refusal does. These steps keep a streaming client correct.

**1. Read the outcome from `message_delta`.** In a stream, both `stop_reason` and `stop_details` are delivered inside the `delta` of the `message_delta` event. In Python, with each event decoded into a dict:

```python
refused = False
details = None
for event in events:
    if event["type"] == "message_delta":
        if event["delta"].get("stop_reason") == "refusal":
            refused = True
            details = event["delta"]["stop_details"]
```

**2. Test the stop reason, not the presence of details.** Normally `stop_details` is `null` unless the response was refused. When Resumable Messages is on, though, all responses carry the object, with a `type` that mirrors `stop_reason`.

**3. Hold tool calls until the stop reason is known.** A `tool_use` block may stream to completion and still be followed by a refusal, which takes the place of `stop_reason: "tool_use"`. Do not execute that call.

**4. Discard what was streamed.** If the refusal came midway, the blocks received so far are unfinished and should be dropped. If it came before any output, `content` is empty and there is nothing to keep. Either way, the request was counted toward rate limits.

**5. Treat `recommended_model` with care.** It appears in the details only when the request included `fallbacks`. It is a suggestion, and the request may be invalid for that model. The `fallback_credit_token` and `fallback_has_prefill_claim` fields show up when a fallback credit beta is used.